`"thread": {"type": "create"}` starts a message thread, a short-lived server-side copy of a conversation (beta, Claude Messages API). The request is otherwise a normal first request, with the full conversation, `system` and `tools`. The API saves the conversation, Claude's reply included, under the response `id`. In the Python SDK, here without tools:

```python
client = anthropic.Anthropic()

first = client.beta.messages.create(
    model="claude-opus-5-6",
    max_tokens=1024,
    system="You are a support agent for Acme. Keep replies short.",
    messages=[{"role": "user", "content": "Hi! I have a question about an order."}],
    thread={"type": "create"},
    betas=["message-threads-2026-08-12"],
)
```